**organization_id is marked optional on the plugin marketplace lookup. Is there any case where I can't skip it?**

There is one. If your key has no organization of its own, it must always pass the `organization_id` query parameter when calling the Claude API's Get Plugin Marketplace endpoint, `GET /v1/organizations/plugin_marketplaces/{marketplace_id}`. Give the value as the organization's UUID or its `org_`-prefixed ID; any other form returns a 400.

```bash
curl "https://api.anthropic.com/v1/organizations/plugin_marketplaces/$MARKETPLACE_ID?organization_id=$ORG_ID" \
    -H 'anthropic-version: 2026-10-21' \
    -H "Authorization: Bearer $ANTHROPIC_API_KEY"
```

The endpoint is part of the Plugins API, available to Claude Enterprise organizations only, so the organization you name needs to be one where that API is available, or the call returns a 404.